Marta runs two yoga studios, each a separate customer of a class-scheduling assistant built on the Claude API. She typed `Marta@example.com` on one signup form and `marta@example.com` with a trailing space on the other. The developer's hashes of the two addresses differ.

This matters for Claude Platform user profiles, the per-customer records sent to Anthropic. Their `name_hash` and `email_hash` fields let Anthropic see which of your user profiles share a name or email address. You compute them with a function you choose, and only values computed the same way match. Every user profile should therefore go through one function, with case and whitespace handled identically. One possible choice in Python:

```python
import hashlib

def hash_value(value):
    return hashlib.sha256(value.strip().lower().encode()).hexdigest()
```

Both of Marta's addresses now produce the same `external_user_details.email_hash`.